**I've got a domain with several IDs under `idp_connection_ids`. What do they point to, and does being listed mean people can sign in through them?**

In the Compliance API's response to `GET /v1/compliance/organizations/{organization_id}/settings`, each `verified_domains` entry uses `idp_connection_ids` to name the identity provider (IdP) connections that the domain sends single sign-on to. They appear in the order they were added to the domain, and an empty array means the domain routes to none.

To resolve an ID, match it against `id` in the `identity_providers` setting. Being listed isn't enough: a connection is usable only while its single sign-on is enabled, which `sso_enabled` reports there. Both settings are returned only to API keys not restricted to a single organization.